**Provider files and partials compared: Claude for Financial Advisors**

Two folders in Anthropic's Claude for Financial Advisors plugin hold text that lives outside any single skill: `providers/` and `partials/`. They differ in what they contain and in when they are read.

| | Provider files | Partials |
|---|---|---|
| Location | `providers/<provider>/<job>.md` | `partials/` |
| Content | What is particular to asking one provider's system | Passages that several skills share |
| Example or form | `providers/cais/ask-caisey.md` | `@${CLAUDE_PLUGIN_ROOT}/partials/<path>` |
| Attached when a skill loads | No | Yes, where a `SKILL.md` names the partial |

A provider file records the things that change when the provider's system changes: how to word a question to it, which conversation a question belongs in, and what to do with an answer that only this provider gives. Each provider has one folder, named exactly as its connector is keyed in `.mcp.json`, the file that declares the plugin's connectors to third-party systems.

The folder is needed because of a rule for the rest of the plugin. Skills and agents state connector behaviour generically and never describe how one provider behaves, so that description goes in `providers/`.

A partial is attached wherever a skill's `SKILL.md` names it. A provider's files are read on three occasions: when a skill reads that provider, when it shows a source the provider cited, and when it shows what the provider offers once connected. They are read at no other time.